Landing projects in 3 to 5x less time was one of three subjects that Anthropic's introduction named for a conversation between Boris Cherny and Andy Fang. The other two were handing everyone tokens to experiment with and the reason leaders need to play with the tools personally. Cherny created Claude Code, Fang is co-founder and CTO of DoorDash, and the conversation was published as the DoorDash installment of the Office Hours interview series.